**Q: I'm building a "show reasoning" panel on top of Claude Haiku 5.5. What do I have to set so there's text to put in it?**

Set `display: "summarized"`. Claude Haiku 5.5 omits thinking text from its responses by default, so without that setting your panel would have nothing to show. The absence of text doesn't mean the model skipped reasoning: adaptive thinking is on by default for Claude Haiku 5.5, and only the visible text is left out. With `display: "summarized"` you receive summaries of the thinking, so label the panel accordingly. If some other part of your app never shows reasoning, it can keep the default and leave `display` alone.